**Briefing: fast mode on Claude Opus 4.8**

Fast mode is an Anthropic option that runs a Claude model at a higher speed than normal. On May 28, 2026, an entry in Anthropic's changelog, labeled Beta, announced that fast mode supports Claude Opus 4.8.

**Speed.** According to Anthropic, Claude Opus 4.8 in fast mode runs at 2.5 times the model's normal speed.

**Price.** The announced rates were $10 per million input tokens and $50 per million output tokens. Input tokens are the units of text sent to the model, and output tokens are the units that it generates, so generated text cost five times as much per token as submitted text. Anthropic described these rates as three times less expensive than fast mode was on earlier models, which it also put as a third of the earlier cost. That comparison is between fast mode on Opus 4.8 and fast mode on previous models. It is not a comparison with Opus 4.8 at normal speed.

**Availability.** At the time of the announcement, fast mode for Opus 4.8 was a research preview, and it was offered only on the Claude API. Anthropic qualified both conditions with the words "for now."

**Claude Code.** The same entry changed a default for Claude Code users. As of May 28, 2026, the `/fast` command in Claude Code runs on Claude Opus 4.8 by default.